**Clearing out a report aimed at the wrong team**

While tidying up, an Admin at a retail chain finds an analysis of Claude usage that a colleague ran for the wrong department. The colleague is away on leave, and the mistaken write-up keeps being confused with the correct one. The Admin wonders whether she has to wait for its creator to return.

She doesn't. In smart reports, the Claude Enterprise feature that analyzes how a team uses Claude, Admins can delete any report, including one that someone else set up. She can remove the mistaken report herself. If a replacement is needed, an Admin is also among the roles that can choose a new report's scope, along with Primary Owners, Owners and custom roles with analytics view access. A new report counts toward the organization's limit of 10 per month at no charge.